# Questions about usage with a null `api_key_id`

These answers concern Claude Console organizations that group by `api_key_id` in the Usage and Cost Analytics API, a beta API on Claude Platform.

**Why does some usage have no key?**
Some requests never used one. Work done from the Claude Console and calls made with a Workload Identity Federation token both report `api_key_id: null`.

**Can keyless usage still be tied to someone?**
Often it can, through the `actor` dimension, which records who a request is attributed to. For a Workload Identity Federation token, the `actor` is the service account the token acts as.

**Why do some Claude Code users have a key ID while others don't?**
The sign-in method differs. When a member signs in with a Claude Console account and Claude Code creates an API key, `api_key_id` holds that key's ID, and the key is kept in the Claude Code workspace. After a sign-in without an API key, the field is `null`. The `actor` is the member in both cases, so group by `actor` to see Claude Code members consistently.

**What is this `svac_...` account that nobody on the team created?**
It may be the Anthropic-managed service account that receives the attribution for token usage from some Claude Managed Agents sessions. That usage has a `null` `api_key_id`, and the account is absent from the list of service accounts you create.

**How does a key filter keep keyless usage in its results?**
Give the `api_key_ids[]` filter an entry with no value:

```text
api_key_ids[]=apikey_01Rj2N8SVvo6BePZj99NhmiT&api_key_ids[]=
```

The first entry selects that key's requests, and the empty one adds usage that had no API key.